Every model call from a hotel housekeeping dispatcher on Claude Sonnet 5.5 leaves through a proxy that another team operates. The developer is tempted to skip it while checking how the API reacts to altered history, since a direct connection is quicker to set up.

Skipping it would test the wrong route. The `--self-test` run of `drop_block_probe.py` verifies preserved thinking, which compares a returned `thinking` block with the conversation before it. A gateway or proxy between the harness and the API may remove the `anthropic-beta` header or the `block_binding` field, and then the check doesn't run for that request. A direct pass says nothing about such a layer.

The self-test should therefore go through the same proxy as production, using a test key rather than production traffic. If the deliberately edited replay loses no block there, the probe prints `NOT WIRED` and exits 1, and later measurements would be meaningless.